Basic documentation of core features is enough for a Model Context Protocol (MCP) SDK to meet the documentation depth of Tier 2, but reaching Tier 1 takes comprehensive documentation with an example for every feature. A published dependency update policy is required either way, so it does not distinguish the two levels. These documentation rules belong to the SDK tiering system of SEP-1730 (created 2025-10-29), a historical record; the current MCP specification and its changelog govern later changes.